**Pre-rollout checklist: evaluating a directory connector for a Claude Team or Enterprise organization**

A connector gives Claude access to an outside service, and the Connectors Directory lists the available ones. An Owner or Primary Owner can use these checks before announcing one to members.

**Does the team want a live interface in the chat?** Look for the Interactive badge on the connector in the Connectors Directory. Only some connectors are interactive. Those that are can render dashboards, task boards, design tools and similar live interfaces directly within a Claude conversation.

**Do files need to move between Claude and the service?** File transfers with connectors are a beta feature, and on Team and Enterprise plans they are off until someone enables them. That person has to be an Owner or Primary Owner. Under File transfers, turn on "File uploads to connectors," "File downloads from connectors," or both, depending on the direction you need.

**What protects the data on its way?** Every data transfer is encrypted, and members can sync to Claude only content they already have permission to view where it originates.

**Where does the service handle the data?** The connected service processes it on its own infrastructure, under its own terms, possibly outside the United States. Claude settings that control where inference runs, such as the US-only inference setting on Enterprise plans, have no effect on where a third-party service operates. Review what access the service requests during the connection process.